PROPOSE-DETECTORS.md, in the fraud-detection skill of Anthropic's anthropics/healthcare repository, tells Claude when and how to launch the step that proposes new detectors. It comes after step 5 of SKILL.md, at which point `$FRAUD_OUT_DIR/referrals.final.json` exists. Claude then calls the Workflow tool with these values:

```
scriptPath: ${CLAUDE_PLUGIN_ROOT}/skills/fraud-detection/workflows/propose-detectors.js
args: { corpusDb, quarter, lob, pluginRoot, dataRoot, outDir: $FRAUD_OUT_DIR }
```